Marcus works at a firm that shares reports with clients and other stakeholders. His manager often stops by with questions such as who can open a particular set of materials and whether anyone has looked at them, and he wants to answer without a long search.

Financial services is one of the workflows in the Claude marketplace listing for the DocSend connector, which connects Dropbox DocSend to Claude. According to the listing, it supports managing sensitive client and stakeholder workflows, controlling access to shared materials, monitoring engagement, and quickly answering questions about the user's DocSend data.

With the connector added, Marcus can put his manager's questions to Claude in natural language, ask it to adjust access to shared materials, and have it report on engagement. The connector does this with his authorized DocSend data while respecting his existing access controls.